A product manager at a small app studio has been asked to find one place where her team can build features that produce pictures, video clips, sound and three-dimensional models. She would also like it to work with the Claude tools her company already buys. While browsing the Claude Marketplace, a catalog of products from Anthropic's partners, she finds fal. Its listing describes fal as a generative media platform "for creating and scaling AI image, video, audio, and 3D applications," which covers all four media types on her list. The entry is categorized as a generative media platform and carries the label "Powered by Claude." She adds fal to her shortlist because it handles every medium she needs and because the listing ties it to Claude.